The gap was 117.3 versus 88.0 on real faults outside the known-bug list, as graded by Claude models, and that is where a multi-agent crew beat a single plain Opus session in a test on 98 pull requests. On the 73 known bugs the two were close: 52.7 fixed for the crew and 50.0 for the lone session. Price favored the Opus session, which cost $0.70 a pull request to the crew's $1.03. These averages were reported by the authors of `pr-review-crew` in claude-quickstarts for their default setup, named Balanced.